**$2/$10 per Mtok as a standard list price**

$2/$10 per Mtok (million tokens) is Sonnet 5's pricing, and Claude Code stopped describing it as a limited-time promo. Two places were updated to call it the standard list price: the bundled `claude-api` skill and the picker opened with `/model`. The update was made in Claude Code 2.1.243.